Procurement at a catering company announces that Claude Enterprise has been purchased through AWS Marketplace. A developer who needs to generate menu descriptions from code takes this as a green light and plans the integration around the new subscription.

The purchase is a different product from the one the project needs. Claude Enterprise procured through AWS Marketplace is a claude.ai plan, meaning the Claude chat product. It is not an API platform, and it is managed at claude.ai. Its account and migration behavior also differ from those of Claude Platform on AWS, so instructions for one shouldn't be applied to the other. The Claude Help Center at https://support.claude.com covers the Enterprise plan.

For menu descriptions generated from code and billed through AWS Marketplace, the product is Claude Platform on AWS, the Claude API platform managed in the Claude Console and the AWS Console.